**Individual usage as a way to spot support needs**

The Individual usage view in Claude Code usage analytics reports, for the current month, how many lines of code each team member has accepted from Claude Code, identified by email address. Monitoring these patterns helps an organization notice team members who might benefit from additional support. The feature is available for Team and Enterprise plans and the Claude Console. A person who is absent from the list altogether should update Claude Code to the most recent version, because version 2.0.28 is the first to support the analytics.